**Dropping a fallback to standard speed in Python, TypeScript, Ruby or PHP**

When a refused fast mode request on the Claude API should fall back at standard speed through client-side fallback, the entry needs an explicit null for `speed`. Three of these SDKs use the language's own empty value inside the entry: `{"model": model, "speed": None}` in Python, `{ model, speed: null }` in TypeScript, and `{model: model, speed: nil}` in Ruby. PHP builds the entry with the `BetaFallbackParam` class and calls `withSpeed`:

```php
BetaFallbackParam::with(model: $model)->withSpeed(null)
```